A university physician started a drug study himself, with no company involved, and wondered whether anyone could be named as the party in charge on his protocol's cover. The protocol template in the clinical-trial-protocol skill of Anthropic's anthropics/healthcare repository, FDA-Clinical-Protocol-Template.md, gives a definition under its IND/IDE Sponsor field (Investigational New Drug or Investigational Device Exemption).

By that definition, a sponsor can be an individual, a pharmaceutical or medical device company, a governmental agency, an academic institution, a private organization, or another organization. What makes a party the sponsor is its role: it "takes responsibility for and initiates a clinical investigation."

A company is therefore not required. Either the physician or his university could fit, depending on which one takes responsibility for the investigation and initiates it. The title page asks for the sponsor's name if applicable.